**Question: Budgeting question. Which parts of working with uploaded files on the Claude API do I pay for?**

You pay for use in messages, not for file management. With the Claude Files API, the file operations (upload, list and delete) are free. Charges come when a Messages API request references a file by its `file_id`: the file content used in that message is billed as input tokens.

Take a script that uploads one contract, lists the stored files, asks Claude three questions about the contract in three requests, and deletes it. The upload, list and delete calls cost nothing. The three requests each use the contract's content, which is billed as input tokens. A stored file saves you the repeated upload, while the input-token billing for its content still applies.